A backend developer notices that her document-analysis service sends the same long file to a model again and again, with only a short question changing each time. She wants to know how much speed could be gained from that repetition. Hebbia described the same pattern in Anthropic's case study, and the relevant feature is Claude's prompt caching. Hebbia Product Manager Divya Mehta said that in Hebbia's document processing, "the prompt is a handful of tokens, but the document is exactly the same every single time." The case study states that with 95% of tokens repeated across document analysis, prompt caching can reduce response times by up to 85%. The developer should read 85% as an upper limit, stated for Hebbia's workload where 95% of tokens repeat.